An IT administrator is about to open an AI assistant to staff in many departments, and she wants to know what made it manageable elsewhere to decide who gets in. At GitLab, part of the answer was SSO, or single sign-on, where people reach a tool through one company login.

According to Anthropic's GitLab case study, features like SSO greatly streamlined the process of bringing Claude for Work to internal team members across a variety of functions. The case study gives the reason: such features made it easier and more secure to control team member access to Claude. SSO is named there as one example among the features that helped GitLab's internal rollout of the Claude Enterprise plan.